**Rule shapes compared: the OpenShell 0.1.2 prover and agentpolicy**

The `openshell-policy` quickstart in anthropics/claude-quickstarts uses OpenShell's prover to check a sandbox policy against a ceiling, the signed upper limit on an agent's network access. A policy that proves inside its ceiling allows no binary, host, port, method or path that the ceiling does not allow, for the rule shapes the prover models. With OpenShell 0.1.2, the `agentpolicy` tool handles each shape as follows.

| Rule shape | Prover | agentpolicy |
|---|---|---|
| `protocol: rest`, `enforcement: enforce`, an `access` preset or method-and-path `rules` | Decides | Follows the answer |
| No protocol or `protocol: tcp` (host, port, binary only) | Decides | Follows; inside a REST ceiling rule it exceeds |
| Exact host under a wildcard-host ceiling rule | `exceeds_boundary` | Rejects, so ceilings should use exact hosts |
| `deny_rules` in a proposal or grant | Subtracts them, even one with no path, which OpenShell does not enforce | Drops them before the proof |
| `enforcement: audit` or none, `tls: skip` | `unsupported` | Leaves for a person |
| `allowed_ips` | Passes it | Leaves for a person |
| Mid-path wildcard (`/repos/*/x/**` against a wildcard ceiling) | May time out | Retries, then leaves for a person |
| Query-parameter rules; GraphQL, MCP, JSON-RPC options | `unsupported` or not translated | Leaves for a person |
| `credential_binding` | Not checked | Not used |

`tests/test_real_prover.py` pins these answers, and CI runs it. Deny rules belong only in the ceiling, each with a method and a path, because every proof fails against a ceiling that has one without both.

The proof is silent on query strings, headers, bodies, traffic after an upgrade, and what the agent did with an allowed request. It compares two files, so a ceiling equal to the policy, or written by the policy's author, proves nothing.